Divya Mehta, founding product manager at the finance AI company Hebbia, said in July 2026 that "Compressing the deal lifecycle has a massive impact on a firm's ability to compete for those investments." She also described a change in customer conversations. Two or three years earlier, the questions were defensive, about hallucinations and whether the math was right. By her account they had moved to automating more of a workflow, sequencing more steps together, and generating ten, fifteen or twenty slide decks in one click with high fidelity and consistency.